# Questions to Ask Before Adopting Lovable

Lovable is a platform for building apps and websites through conversation. The answers below follow its Claude Marketplace listing.

**What does a user have to supply to get started?**
A plain-language description of the thing to be built is the starting input. From there, Lovable handles the setup, the architecture and the code.

**Does someone have to configure a backend separately?**
The listing says that a production-ready backend, the part of an app that works behind its interface, is set up automatically. It names scalable databases, secure login, file uploads and live updates as the components. A team whose app needs users to sign in and upload files would find both needs on that list.

**Can the app include AI features?**
Yes, according to the listing, which says that features like chat, image generation and text analysis can be added in minutes. These differ from the backend components in one respect: the backend is set up for the user automatically, while AI features are something the user adds.

**Where is Lovable purchased?**
It is available through the Claude Marketplace.

**Does an existing arrangement with Anthropic matter?**
It can. If an organization has an existing Anthropic commitment, it can apply that commitment to Lovable in the Claude Marketplace. For help in choosing an approach, the listing says, "Contact our team to find the right path for your organization."